**Status `✘ Blocked by enterprise managed policy`**

`✘ Blocked by enterprise managed policy` is one of the status indicators that Claude Code prints for a Model Context Protocol (MCP) server when you run `claude mcp list`. It means that one of your organization's policies blocks the server, and as a result Claude Code won't connect to it. To find out which policy is responsible, ask your administrator.